**Q: In my terminal I get one tidy summary from nested subagents, but under `claude -p` an extra report sometimes arrives in the main conversation. Is that a bug?**

No, the default waiting behavior differs by how Claude Code is run. In an interactive terminal session, a subagent that launches background subagents waits for their results before it finishes, so only the top-level subagent's summary comes back to you.

With `claude -p` and the Agent SDK, the spawning subagent waits only for a nested subagent that runs in the foreground. A nested subagent running in the background reports to your main conversation if it outlasts the subagent that spawned it, which would explain the extra report.